**Filling in an inventory of our integrations. One column says "upstream API version." What do I enter for a service built on the Anthropic Rust SDK?**

Enter `2026-10-21`, provided that you're on the currently documented version of the SDK. That date-shaped value is the Claude API version that this version of the `anthropic` crate sends.

Keep it apart from two other numbers you might have at hand. The crate has its own SemVer release number, and the SDK is in beta, ahead of version 1.0. The minimum Rust version, 1.94.1, describes your toolchain. Neither of those is the API version. Because `2026-10-21` is tied to this particular SDK version, note the crate version next to it in your inventory.